A JSON object showing `"type": "service_account"` describes a non-human identity in a Claude API organization. One sample of such an object also has `"name": "ci-deploy-bot"` and `"organization_role": "admin"`, and writes timestamps as strings like `"2024-10-30T23:58:27.427722Z"` in `created_at` and `updated_at`. These sample values come from the example response of Get Service Account, `GET /v1/organizations/service_accounts/{service_account_id}`, which returns a `ServiceAccount` object.